**Question:** I'm declaring `computer_toolset_20260801` in my Claude Messages API request. Can I adjust individual actions like zoom or scrolling, or is the toolset all-or-nothing?

**Answer:** Individual actions, called members, can be adjusted through the entry's `configs` object, which holds overrides keyed by member name. The keys include `middle_click`, `mouse_move`, `right_click`, `screenshot`, `scroll`, `triple_click`, `wait` and `zoom`, and each one is optional or null. Every member is enabled by default, and a member keeps its defaults when its key is absent. Members disabled through `configs` are removed from the schema served to the model. The single-tool option `enable_zoom` is not a field of a toolset entry, so zoom is controlled with `configs.zoom.enabled` in the `tools` array of `POST /v1/messages`:

```json
{
  "type": "computer_toolset_20260801",
  "configs": {"zoom": {"enabled": false}}
}
```